**Telling the server where each provider's secrets are**

Each secret manager is located differently in the settings of self-hosted Claude Managed Agents. An AWS region goes in `region` with `type: aws_secrets_manager`. A Google Cloud project ID, never its number, goes in `project` with `type: gcp_secret_manager`. An Azure key vault's URL goes in `vault_url` with `type: azure_key_vault`, and a HashiCorp Vault server's address goes in `address` with `type: hashicorp_vault`. All four also need a `prefix`, for example `cma-server/prod/` on AWS or HashiCorp Vault and `cma-server-prod--` on Google Cloud or Azure. These settings sit together in the `secret_store` block.